A dental office manager has just had Claude write up her monthly supply reconciliation as something she can request by name. It reads well, she is short on time, and she wonders whether trying it out first is really necessary.

The build-agent skill in Anthropic's Small Business plugin says the trial cannot be skipped. Its instruction to Claude is "Do not skip the test run," because "an untested skill gets checked manually forever, which saves nothing." Claude is to run the new skill on a case whose answer the owner already knows, ideally the one she walked through, and show its output next to what she got by hand. If the two differ, Claude fixes the skill and runs it again rather than asking her to accept a near-miss. An owner who has seen it reproduce a known-good result will schedule it.